`getMyValue()`, declared `public` over a `private` field `myValue`, yields a schema property called `"myValue"` in the Claude Java SDK. When the SDK derives a JSON schema for structured outputs from such a class, it takes the property name from the getter method. A getter with an unconventional name needs Jackson's `@JsonProperty` annotation on the method.

```java
static class Holder {
    private String myValue;

    public String getMyValue() {
        return myValue;
    }
}
```